# Pull request comments on `build_continue_messages`

The Python function below is meant to let Claude continue an unfinished Resumable Messages (beta) turn when no usable resumption token exists. `run_tools` is the application's own helper, and it returns `tool_result` blocks.

```python
def build_continue_messages(history, complete_blocks, prompt_block):
    results = run_tools(complete_blocks)
    return history + [
        {"role": "assistant", "content": complete_blocks},
        {"role": "user", "content": [prompt_block] + results},
    ]
```

**Comment 1: ordering.** The results belong at the start of the `user` message, so write `results + [prompt_block]`. Every `tool_use` block needs a `tool_result`, with skipped calls as the exception.

**Comment 2: refusals.** `run_tools` executes unconditionally. When the turn ended in a refusal, leave the calls unexecuted and answer them with error results.

**Comment 3: leftover blocks.** `complete_blocks` passes through unfiltered. Drop any `server_tool_use` or `mcp_tool_use` block that lacks a result, unless it is skipped. Also drop any `connector_text` block that isn't followed by a tool call or a `fallback` block.

**Comment 4: partial text.** Sending the `user` message after the complete blocks is correct, but Claude won't see the block that was cut short. If its text matters, append a copy as a `text` block at the end of the `assistant` message.

**Comment 5: which rules apply.** The description says that this logic was adapted from another feature's handling of the same stop. These requests enable Resumable Messages, so its troubleshooting fixes replace those other steps. The preparation has to finish before the request is sent.